LZ Virtual Mail, the Claude Marketplace listing for LegalZoom Virtual Mail, lets users ask Claude about new or unread postal mail, search for specific items, and read or summarize scanned documents. The listing names six ways to find mail: by sender, recipient, date, status, tag or content. It requires a LegalZoom Virtual Mail account, and some features depend on the account, plan, verification status and the actions available for each mail item.